Yesterday a freelance developer pasted a long credential string into the `.env` file of a cURL-based tool that drafts birthday-card verses. It worked that afternoon. Today the same saved string no longer gets her through to Claude Models on Google Cloud (Anthropic managed).

The string is a Google access token, and these tokens are short-lived. Raw HTTP calls to this offering send the token in an `Authorization: Bearer` header, and the token comes from Application Default Credentials (ADC), the Google credentials configured for the calling identity. On a machine with the gcloud CLI installed, this command prints one:

```bash
gcloud auth application-default print-access-token
```

The fix is to delete the stored value and have the tool run that command whenever it needs a token, putting the fresh output after `Bearer` in the header.